"An AI coach that could stay clinically accurate and know when to hand off to a human" was what Wondr Health needed, according to Jason Dehler, Blank Metal's Healthcare practice lead. Wondr's team said the healthcare setting called for a model able to manage sensitive, emotionally loaded conversations "with accuracy, empathy, and no hallucinations." Empathy was the quality for which that team selected Claude, the model Blank Metal had come in planning to use for the Wonda coaching layer.